Identifying individual customers takes an extra decision when the platform's vault holds a single credential per MCP server. A business can either create one vault credential per customer session or send a signed claim and have its gateway verify that claim on each request. In both cases its MCP server derives the customer from the authenticated request. This is the arrangement that the anthropics/commerce-agents backend guide describes for running Claude Commerce Agents, Anthropic's shopping and merchant agents, on Managed Agents.